SEP-2640, the Model Context Protocol (MCP) Skills Extension proposal (created 2026-04-23, Final status), places two duties on clients for the case where the Agent Skills specification changes in a backwards incompatible way. Clients MUST honor any backwards compatibility mechanisms that the Agent Skills specification provides. They also SHOULD continue to support that specification as it existed prior to the incompatible change. The rule matters because the extension delegates the skill format to Agent Skills and picks up its revisions automatically.